Fatima runs backend services for an online shop and asks Claude Code to help clean up stale records. She has grown used to pressing `Esc` twice whenever an edit goes wrong, and she assumes the same move would reverse a bad delete on the staging database.

It wouldn't. That rewind relies on checkpoints, which are snapshots of the files Claude edits, and they only cover file changes. Actions that affect remote systems, such as databases, APIs and deployments, can't be checkpointed in Claude Code.

For those actions, the control is her permission mode and permission rules, which decide what Claude can do without asking. For the cleanup, Fatima can choose Manual mode, where Claude asks before file edits and shell commands. She then sees the database command before it runs and can refuse it.